Claude Platform on AWS relies on AWS systems for access, auditing, and payment. Customers authenticate with AWS IAM, and they audit with CloudTrail. Charges are paid on a single AWS invoice, and that invoice counts toward the commitments the customer already holds with AWS, according to Anthropic's changelog announcement of general availability.